Once more TLS-terminated tunnels are open than the limit permits, a client is answered 503 with the code `too_many_tunnels`. Two HTTP methods, `TRACE` and `TRACK`, never get as far as the external decider process: whether they arrive over plain HTTP or within a terminated tunnel, they are turned away with 405 and `method_refused`. Both codes are values of the `X-Deny-Reason` header written by srt-proxy, Anthropic's Sandbox Runtime proxy.